**The wait tool: checked after the last message**

The wait tool, which Claude uses to wait for async tool calls in the Claude Messages API, is required on certain requests. If a request contains a running result or a late result, the wait tool must be available after the last message, or the request returns a 400 error. The check concerns the state at the end of `messages`, which makes it relevant when mid-conversation tool changes (beta) add or withdraw tools along the way.